**Both Arize AI and Databricks came up in our planning meeting, and nobody knew whether Claude's OpenTelemetry output works with them. Does it?**

Yes, each is an Anthropic partner for Claude OpenTelemetry traces. Their descriptions overlap: Arize AI is a unified observability and evaluation platform for AI, and Databricks is a unified AI control plane for observability and evaluation. So both pair observability with evaluation. The traces come from the Anthropic SDK, the Claude API, or both, and cover Messages API requests, tool uses and Managed Agents sessions. If you plan to use API tracing, it's available on the Claude API, Claude Platform on AWS, and Claude Models on Google Cloud (Anthropic managed), and setting it up takes Admin permission.